**Prefill never runs together with thinking**

Prefill is the practice of ending a Claude API request with an `assistant` message. No model combines it with thinking, but the outcome differs. Claude 4.6 and later models, along with Claude Mythos Preview, reject prefill. Other models, such as Claude Opus 4.5 and Claude Haiku 4.5, accept the prefilled request, and the API serves it with thinking off.